**Q: Our README's endpoint docs keep falling behind whenever someone edits the API code, and I'm tired of chasing people about it. Can Claude Code Action handle that for us?**

It can. Trigger the workflow on `pull_request` with a `paths:` filter that matches your API files, and give Claude Code Action a `prompt` asking for the README update:

```yaml
on:
  pull_request:
    paths:
      - "src/api/**/*.ts"

steps:
  - uses: anthropics/claude-code-action@v1
    with:
      prompt: |
        Update the API documentation in README.md to reflect
        the changes made to the API endpoints in this PR.
      anthropic_api_key: ${{ secrets.ANTHROPIC_API_KEY }}
```

When matching files change, the action detects the `prompt` and runs in agent mode, meaning it executes without an @claude mention. Claude updates the README with the latest endpoint documentation and pushes the changes back to the PR. The action's documentation points to `examples/pr-review-filtered-paths.yml` as a related example.